**`worktree.sparsePaths` (Claude Code setting)**

`worktree.sparsePaths` makes Claude Code check out the listed directories through git sparse-checkout in the worktrees that the `--worktree` flag, the `EnterWorktree` tool, isolated subagents, and background sessions create. Those directories plus root-level files are written to disk, which is faster in large monorepos. The value is an array of directory paths relative to the repository root. Left unset, each worktree checks out the whole tree. Keep `.claude` in the list so worktrees retain the repository's `.claude/settings.json` and `.claude/rules/`.

```json
{
  "worktree": {
    "sparsePaths": [".claude", "packages/my-app", "shared/utils"]
  }
}
```